A marketplace, in Claude Code, is a catalog that Claude Code installs plugins from. Marketplaces matter when you read plugin errors, because each message belongs to the stage that produced it, and that stage isn't always the command you ran. An install command can fail, for example, because the marketplace it names is missing. In that case the message concerns adding a marketplace, even though you typed an install.